# Questions and answers for a team adopting Claude for Outlook

**Does everyone need a Claude account?**
No. The Claude for Outlook add-in is generally available with Pro, Max, Team, and Enterprise plans, and it also works without Claude accounts in an organization that routes API traffic through an internal LLM gateway, Amazon Bedrock, Google Cloud Vertex AI, or Microsoft Foundry. Teams that run Claude Code through a gateway will recognize the pattern, because it is the same one. On those platforms the add-in supports Claude Opus 4.7 and later and Claude Sonnet 5 and later.

**When does Claude read a person's sent mail to learn their style?**
Only after the person says yes during setup, or selects "Learn my writing style" under Writing style in Settings and confirms. Claude then makes one pass over recent sent mail and writes a style guide, which keeps drafts close to the person's sentence length and formality register. Other tasks, such as drafting a reply, can still involve reading sent messages.

**Can that learning be removed?**
Yes. "Delete what Claude has learned about my writing", also under Writing style in Settings, deletes three things: the style guide, Claude's scratchpad, and what Claude learned from the person's edits on that device.

**How does Claude find an old conversation?**
It chooses words from the request and runs a keyword search of the mailbox. A request like "Find the email where Dana sent the revised term sheet" returns citations, each of which opens the source message in Outlook so the answer can be verified. The search covers only the person's own mailbox, since shared and delegate mailboxes are not supported.